Renee leads a small DevOps team. A teammate wants to install a Claude Code add-on that makes tool calls of its own, and he argues that the team's list of forbidden actions will contain it. The list looks like this:

```json
{
  "permissions": {
    "deny": ["Agent(Explore)"]
  }
}
```

Entries like this are permission rules, which pre-approve, deny, or require approval for specific Claude Code actions. The add-on is a mod. A permission rule shouldn't be relied on to stop a tool call that a mod makes itself.

That case differs from a mod approving one of Claude's calls through the `tool.check` event. There, with the built-in guard loaded, a deny rule's refusal holds by default against a mod that isn't your organization's. For calls the mod originates, Renee needs to decide whether to trust the mod before the team installs it.